**`defer_loading: true` as the exception to stable `tools`**

`defer_loading: true` marks the one kind of tool exempt from the stability rule in Claude API compaction (beta, `compact-2026-09-04`), and the exemption lasts only while nothing has referenced that tool. The rule itself concerns thinking in kept turns, the turns after the compaction block, on preserved-thinking models such as `claude-sonnet-5-5`. For that thinking to stay valid, the compaction request carries the same `system` and `tools` as the requests that produced the thinking, and later requests carry them unchanged too.